An operations administrator maintains a reverse proxy in front of several MCP servers. The proxy can spot malformed headers and return an HTTP status, but generating a JSON-RPC body would take custom scripting that he would rather avoid.

Under the Model Context Protocol (MCP) Streamable HTTP transport, revision 2026-07-28, his proxy is an intermediary, a component between client and server, and its obligation is lighter than a server's. When header validation fails, an intermediary MUST answer with an appropriate HTTP error status, for example `400 Bad Request`. It is not required to attach a JSON-RPC error response. He can therefore configure a plain `400` and skip the script. The MCP servers behind the proxy have the stricter duty: their rejections MUST use `400 Bad Request` and MUST include JSON-RPC error `-32020` (`HeaderMismatch`).